**`claude-chat-history` and `claude-chat-history-second`**

`claude-chat-history` and `claude-chat-history-second` are local stores that Claude for M365 keeps in browser storage on the user's device for saved conversations. Each of the two retains the 50 most recent conversations per user, per organization, per Office app. The add-in deletes older conversations automatically, without any action from the user or an administrator.